Rosa heads engineering at a furniture retailer whose developers run Claude Code through Amazon Bedrock. Before approving the default Opus model for her team, she wants to know whether what developers type, and what comes back, gets stored on the AWS side.

The model in question is Claude Opus 5.6, which Claude Code uses as its default Opus model on Amazon Bedrock wherever the AWS region offers it. Opus 5.6 is classed as a Covered Model. It runs only in an Amazon Bedrock data retention mode, and such a mode retains prompts and responses. The one exception is an account that Anthropic or AWS has confirmed can use the model with zero data retention. Rosa's account has no such confirmation, so any use of Opus 5.6 by her team means that prompts and responses are retained.